**Should I start every prompt with "this is a Python project"?**

*Habit from other tools. I keep telling Claude Code my stack before asking Claude API questions. Is that needed?*

You can drop the habit. The `claude-api` skill, which supplies Claude with API and SDK reference material, works out the language by examining files in the project. A `requirements.txt` points to Python, a `tsconfig.json` to TypeScript and a `go.mod` to Go, to give three examples, and the skill then loads the documentation that fits. The exception is a project with more than one language in it. There Claude asks you which language applies, so that is the moment to answer "Python".